**Our Mac and Windows developers have the hook program at different paths. Does the Enterprise Admin Console handle that?**

*Chatty version: half the team is on Macs, the rest on Windows and Linux, and I can't put the scanner in the same place on all of them.*

The organization-wide JSON for Claude Code makes no distinction by operating system: a hook you put there applies on macOS, Linux, and Windows alike, with the same path everywhere. When the path differs by system and your organization has a parent organization, put the hook in a group's policy instead, choosing a group whose developers all run that one operating system. Each such group then gets a hook with the path that is right for its machines.